`send_to_user`, a developer-defined tool that shows the user a message verbatim while an agent's turn continues, tends to sit unused if it is only defined: Claude Fable 5 rarely calls it without an instruction. The system prompt should carry elicitation language, meaning wording that tells the model when to call the tool, for example:

```text
Between tool calls, when you have content the user must read verbatim (a partial deliverable, a direct answer to their question), call the send_to_user tool with that content. Use send_to_user only for user-facing content, not for narration or reasoning.
```